# Reply to a feature request: a self-service button for Claude API keys

Hi Kofi,

You asked for a button in our developer portal that mints a Claude API key on demand. I looked at whether the Claude Admin API, the interface for managing our Claude Console organization programmatically, could sit behind it. It can't do that job. Key creation happens in the Claude Console, so provisioning can't be automated through the Admin API.

Some of your request is still buildable. For keys that already exist, the Admin API offers three operations:

- It can read keys, which lets the portal show an inventory.
- It can rename keys, which lets us apply our naming convention after someone creates one.
- It can change a key's status.

My proposal is that the button links to the Console, where a member whose role can manage API keys, such as `developer` or `admin`, creates the key. The portal then picks up the key in its inventory and tidies the name.

You also offered to set up the portal's credential yourself. Your role is `developer`, which rules out the two admin routes in a Claude Console organization. Creating a Console Admin API key (the kind that starts with `sk-ant-admin...`) takes the admin organization role. Signing in with the `org:admin` scope to get an access token takes the admin role as well. The Admin API also accepts a personal key or service account key scoped to the organization, but such a key carries only the permissions of its linked account.

I hold the admin role, so I can create the Console Admin API key. The portal would send it in the `x-api-key` header or the `authorization: Bearer` header.

Regards,
Ingrid